On his lunch break, a delivery driver named Terrence tries to hook his medical records up to Claude from the Claude Mobile app and gets nowhere.

The feature he wants is the HealthEx connector, and its initial setup cannot be completed from the Claude Mobile app. He has to start from Claude.ai or the Claude Desktop App:

1. Go to Settings > Connectors.
2. Find "HealthEx".
3. Click "Connect".
4. Choose whether to grant Claude permission to access HealthEx.
5. Follow HealthEx's instructions to complete CLEAR-powered identity verification and give explicit, revocable consent, both required before any clinical records are retrieved.

These steps are for individual users. The connector is available on Claude Pro, Max, and Ultra in the United States at no additional charge.